Writing a script for an online furniture store, an engineer wants to hand a video model two chair photos, a voice recording and a sample clip in one request. He is checking whether the image-to-video option can take all of that.

It cannot. In the QuickDesign CLI, `seedance-2.0-i2v` (Seedance 2.0 Image-to-Video) takes a single `--image` input only. The model card in the QuickDesign skill, part of the anthropics/claude-plugins-community repository, lists what is missing: there is no `image_urls[]` array, no `audio_urls[]` and no `video_urls[]`. His second photo, the recording and the sample clip would have no input to go into.

For the extra photo and the voice, the skill points to `seedance-2.0-r2v`, Seedance 2.0 reference-to-video, whose `--reference-image` flag can be repeated for multiple products and whose `--reference-audio` flag carries voice continuity across segments.